**A progress bar that runs off the edge**

Hannah's writing assistant shows a bar for how full the conversation is. During a long editing session the bar spilled past its container, and her "tokens remaining" label went negative.

Her numbers come from `SDKContextUsage`, the structured `/context` report in the TypeScript Agent SDK (exported from v0.3.232). There, `total_tokens` is Claude Code's estimate of the tokens in use, and it isn't clamped to the window. It can exceed `raw_max_tokens`, the window it is measured against, when the session is over the limit. The `percentage` field is `total_tokens` as a rounded percentage of `raw_max_tokens`, so it can exceed 100 too.

Hannah can clamp the values for drawing:

```typescript
import type { SDKContextUsage } from "@anthropic-ai/claude-agent-sdk";

function barValues(usage: SDKContextUsage) {
  return {
    width: Math.min(usage.percentage, 100),
    remaining: Math.max(usage.raw_max_tokens - usage.total_tokens, 0),
  };
}
```